Vulnerability findings do not have to stay in the Claude.ai dashboard. A team that already tracks work and sends alerts through its own systems can move findings there, for example by pushing new-finding events to Slack or Jira. That particular route uses webhooks; the other two export routes are the Claude Security connector and the Claude Security API. All three belong to Claude Security, the beta code-scanning feature available to Claude Enterprise accounts.